An entry with a zero balance but a non-zero cost basis is a fully disposed asset that still appears in the TRES Finance ledger. The tres-report-analyzer skill for Claude Code has Claude look for these in raw_data, along with negative balances, tokens where Is Verified = False, and holdings with a token amount above 0 valued at 0 in fiat. Claude also gives the Reconciled and Not Reconciled counts, unrealized gains or losses, and, from pivot tabs, portfolio fiat value and the ten largest holdings. The checklist serves Asset Balances, Historical Balance Format and Asset Balances V2.